Late in the month, a homework-feedback service's queue stops draining. Its hand-written HTTP client reads a wait time from each 429 response, finds none, falls back to a short pause, and resends the same job for hours.

The Claude API uses HTTP 429 `rate_limit_error` both for rate limits and for the monthly spend cap of the organization's usage tier, and the two call for different handling. A 429 caused by the tier's spend cap carries no `retry-after` header, the header that tells a client how long to wait. It keeps failing until access resumes, so pausing briefly and resending gets nowhere.

In code, the way to tell the spend cap from a rate limit is to check the error code. When it signals the cap, the service should stop its retry loop, hold the queued jobs, and alert a person. Rate-limit responses can keep using `retry-after`, backoff, and a retry limit.